`AWS_EC2_METADATA_SERVICE_ENDPOINT` applies when Claude Code's self-hosted Agent Proxy runs on AWS and the instance metadata service has been moved. The environment variable has no default. Its value is an `http://` or `https://` URL whose host is an IP address; the proxy refuses a host name. The proxy doesn't send session traffic to this address.

```bash
export AWS_EC2_METADATA_SERVICE_ENDPOINT="http://<ip-address>"
```